Getting Claude Opus 5.6 to call a tool is done by requesting the call in the prompt, because the model doesn't support forcing one. Code that forced tool calls on a model such as Claude Opus 5 or Claude Sonnet 5 can hit a 400 error after migration. Only two types remain valid for the Messages API's `tool_choice` parameter: the default `auto`, and `none`. Java and PHP spell it `toolChoice`, while C# and Go use `ToolChoice`.